The Lorikeet plugin in the Claude marketplace lists four tools that have "workflow" in their names:

```
list_workflows
get_workflow
get_workflow_context
get_natural_language_workflow_guidelines
```

These appear among the 24 tools on the plugin's listing. Lorikeet is a platform whose AI agents serve the customers of complex and regulated businesses across voice, chat and email, according to that listing.